**Briefing: The Zoom Plugin's Video SDK Troubleshooting Reference and Its Support Path**

**What it is.** The GitHub repository anthropics/knowledge-work-plugins includes a partner-built Zoom plugin for Claude, designed to help plan, build and debug Zoom integrations. Its video-sdk skill contains a troubleshooting reference for the Zoom Video SDK. The reference addresses common issues and their solutions across all platforms, grouped into failed session joins, missing video, missing audio and web-specific issues.

**A check before escalating.** According to the reference, error code 0 in the Video SDK often means success. Developers are told to check the SDK enum values, the named values that the codes correspond to. A result of 0 may therefore indicate that nothing went wrong, and it should be confirmed against the enums before it is reported as a fault.

**How to escalate.** The reference prescribes a four-step route to support. The first step is collecting SDK logs. The second is noting which SDK version and which platform are involved. The third is documenting the steps that reproduce the problem. The fourth is contacting Zoom Developer Support at devsupport.zoom.us. Three of the four steps are preparation, so the logs, version, platform and reproduction steps are ready when contact is made.

**Where else to look.** Two resources close the reference:

- The developer forum is at https://devforum.zoom.us/.
- Support is at https://devsupport.zoom.us/.